A computer science student on an internship has a web address for her team's Zoom support assistant and an empty Android screen, and she is unsure what to build first. The `virtual-agent/android` skill in the partner-built Zoom plugin, part of Anthropic's knowledge-work-plugins repository, gives an integration model for Zoom Virtual Agent on Android, and its first two steps answer her question.

First, the app hosts the campaign URL in an Android WebView, the component that displays web content inside a native app. Second, the app injects runtime context into the page through `window.zoomCampaignSdkConfig`.

According to the skill, two more steps complete the model: registering a JavaScript bridge for `exitHandler`, `commonHandler` and `support_handoff`, and applying a URL policy via `shouldOverrideUrlLoading`. She begins with the WebView and the injected `window.zoomCampaignSdkConfig`, then moves on to those.